**How to keep local session transcripts current with the Compliance API**

This procedure is for Claude Enterprise organizations that sync local sessions (conversations on users' machines, such as Claude Code sessions) and need to pick up new messages. It requires a Compliance Access Key with the `read:compliance_user_data` scope. Coverage of some products is in beta.

1. **Record when each run starts.** The next run computes its lower bound from this time.

2. **Overlap the windows.** Set `updated_at.gte` a few minutes earlier than the previous run's start. If that run began at 14:00 UTC, for example:

```bash
curl --fail-with-body -sS -G \
  "https://api.anthropic.com/v1/compliance/apps/sessions/local" \
  -H "x-api-key: $ANTHROPIC_COMPLIANCE_ACCESS_KEY" \
  -H "anthropic-version: 2026-10-21" \
  --data-urlencode "updated_at.gte=2026-07-09T13:55:00Z" \
  --data-urlencode "limit=100"
```

The overlap is needed because a new call becomes queryable only after a short processing delay, and the list's `updated_at` is a lower bound that can briefly trail real activity. With a bound of exactly 14:00, a session whose final call was still indexing at that instant would be lost permanently and without any error, since every later bound is past that call.

3. **Deduplicate sessions on `id`.** Overlapping windows can return the same session more than once.

4. **Re-fetch each transcript** from `GET /v1/compliance/apps/sessions/local/{session_id}/messages`, then deduplicate the messages on their own `id`.

5. **Parse leniently.** Store any `product_surface` value (the field naming the originating product) that you do not recognize as it arrives, and skip fields you did not expect. The job then keeps running when new product surfaces ship.

6. **Consider a reconciliation pass.** Retrieving one session, or its messages, always reflects the exact latest retained call. Periodically revisiting an older window is a more thorough option than making the overlap wider.